Suppose a remote MCP server's authorization server advertises just one of the two values that Claude looks for to use a Client ID Metadata Document, or neither of them. Claude's OAuth client then normally doesn't pick that method, known as CIMD. It turns to its fallback, Dynamic Client Registration (DCR). A developer who wants Claude to use CIMD should make sure that both values appear in the authorization server metadata.